Dmitri is reviewing a colleague's kiosk-testing code and is puzzled by similar-looking type names. One seems to capture what is on the display, and two others end in "Config". He wants to know what each is for.

In the computer toolset of the Claude beta Messages API, `screenshot` is the action that takes a screenshot of the screen. Its input type is `BetaComputerScreenshotInput`, and the call appears as a `BetaComputerScreenshotToolUseBlock` with `name: "screenshot"` and `toolset_name: "computer"`.

The two config types hold config overrides, each for one action. `BetaComputerScreenshotConfig` holds the overrides for `screenshot`, and `BetaComputerScrollConfig` holds them for `scroll`, the action that scrolls the screen. Dmitri can now sort the names: the `Input` type is the `input` of the tool use block, and the `Config` type carries the action's overrides.